**Q: Doesn't the privacy-legal profile template come with the legal deadline for data subject requests already filled in?**

It does not. In the "DSAR process" section of the practice profile template (DSAR means data subject access request), the "Response SLA" field holds the team's internal target. The template says to research the applicable regulatory deadlines for each regime in the company's regulatory footprint and to cite primary sources before committing to it.

The same section, part of the privacy-legal plugin in Anthropic's claude-for-legal repository, records the rough monthly volume of requests and the handler (privacy team, support team or automated). It lists every system where user data lives, such as the prod DB, analytics, support tickets and backups, and it names the method for verifying that the requester is the data subject.